**Q: Audit data for our Claude org comes out of the analytics APIs, right? I already have an analytics key.**

Audit and compliance data comes from the Compliance API, which uses its own key types. Treat it as its own setup, and don't assume that your analytics key covers it.

Anthropic's two product analytics APIs report other things. The Claude Code Analytics API returns daily Claude Code productivity metrics and takes a Console Admin API key. The Claude Enterprise Analytics API returns engagement, adoption, and cost data and takes an Analytics API key, which is an Enterprise Admin API key with the `read:analytics` scope. For the audit and compliance data you are after, set up access to the Compliance API with the key types that it uses.